Sending a 2,000 by 1,500 pixel image to Claude Haiku 5.5 costs roughly 2.5 times the visual tokens that Claude Haiku 4.5 counts for it. The two models downscale at different points. Claude Haiku 4.5, like earlier Haiku models, shrinks anything above 1,568 pixels on the long edge or 1,568 visual tokens, which is the standard tier. Claude Haiku 5.5 downscales only above 2,576 pixels on the long edge or 4,784 visual tokens, the limits of the high-resolution image tier.